**Where do federation rules live in the Anthropic TypeScript SDK? I need to make one and see the ones we already have.**

They sit under the organization namespace, at `client.organization.federation.rules`, where `client` is your Anthropic TypeScript SDK client. Two methods cover what you describe:

```ts
// POST /v1/organizations/federation_rules -> FederationRule
client.organization.federation.rules.create({ ...params });

// GET /v1/organizations/federation_rules -> FederationRulesPageCursor
client.organization.federation.rules.list({ ...params });
```

Both methods take a params object and use the same path, /v1/organizations/federation_rules. The HTTP verb is what differs: `create` sends a POST and gives you back the new rule as a `FederationRule`, while `list` sends a GET and returns a `FederationRulesPageCursor`. The SDK name nests `rules` inside `federation`, but the URL uses the single segment `federation_rules`.